The term interleaved thinking refers to reasoning that Claude performs in the gaps between tool calls on Claude Platform. On a supported model, Claude Sonnet 5.6 for example, a tool returns its result and Claude can consider that result before it makes another call or writes an answer. Each step therefore builds on what the previous result showed. For an agent, the effect is a plan that stays open to revision: findings that arrive midway through a task can redirect the remaining steps, where otherwise the agent would follow the plan it started with.